**`anthropic-workspace-id` is missing from some Claude API responses**

*I assumed this header was on every single response, so my logging code requires it. It broke on an Admin API call and again on a 401. Bug?*

That behavior is expected, and your assumption needs adjusting. The `anthropic-workspace-id` header names the workspace that your credential resolved to, so it is left out in two situations. In the first, the credential doesn't resolve to any workspace, and Admin API requests are an example, since they operate at the organization level. In the second, the request fails before authentication finishes, as with a 401 error. Both of your failures match these cases. Have your logger treat the header as optional.